A developer maintaining a county office's hearing page already shows Zoom's full-page interface and now has to point it at the government version of the service through configuration. In the Zoom Meeting SDK for Web, that full-page mode is Client View, controlled by `ZoomMtg`. For Zoom for Government (ZFG), the Zoom plugin's web reference in Anthropic's knowledge-work-plugins repository sets two things:

```javascript
ZoomMtg.setZoomJSLib('https://source.zoomgov.com/{VERSION}/lib', '/av');
ZoomMtg.init({
  webEndpoint: 'www.zoomgov.com',
});
```

The `setZoomJSLib` call points the library at `source.zoomgov.com`, with `{VERSION}` as a placeholder and `'/av'` as the second argument. The `webEndpoint` option passed to `ZoomMtg.init()` names `www.zoomgov.com`. This is the endpoint option; the alternative is a ZFG-specific npm version of `@zoom/meetingsdk`. Credentials for government applications come from the ZFG Marketplace at marketplace.zoomgov.com.